An accountant on a corporate finance team repeats the same month-end task with Claude and is thinking of writing his own reusable add-on for it. He suspects that someone else may already have built something close, and he would rather check than start from a blank page.

The place to look is the Claude skills catalog. It is Anthropic's public catalog of skills, and the skills in it are contributed by the community. Anthropic's guide to Claude for the financial industry lists the catalog among its resources and describes it as "useful for finding pre-built skills before authoring your own."

The order of work that follows is simple. He browses the Claude skills catalog first for a pre-built skill that matches his task, and he authors his own only if nothing there fits.